**I picture Claude's prompt cache as files on a disk that vanish the second the timer runs out. Close?**

Both halves of that picture are off. For prompt caching on the Claude API, the cached material consists of KV (key-value) cache representations and cryptographic hashes of the cached content. These are held in memory only and are not stored at rest, so there are no cache files on disk.

The timer is also a minimum, and deletion is not tied to its final second. An entry lives at least 5 minutes with the standard lifetime or at least 1 hour with the extended one. After that period it is deleted promptly, though not immediately, so a short gap between the end of the lifetime and removal is possible.